Turning off an organization webhook endpoint, or turning it back on after the API disables it, is a job for the API and not for Terraform. The Anthropic Terraform provider only reports whether deliveries are being sent, as "enabled" or "disabled". That report is the read-only `state` attribute of `anthropic_beta_organization_webhook`, a value Terraform leaves unchanged.